# Decision Guide: Diagnosing SharedArrayBuffer Problems in the Zoom Meeting SDK Web

SharedArrayBuffer, the shared-memory API behind Zoom features like gallery view of up to 25 videos, requires cross-origin isolation. That state comes from two response headers, COOP (`Cross-Origin-Opener-Policy`) and COEP (`Cross-Origin-Embedder-Policy`), or from the `coi-serviceworker.js` service worker on hosts without header control. The Zoom plugin's SharedArrayBuffer guide, in the anthropics/knowledge-work-plugins repository, describes four symptoms.

**Does the error read "SharedArrayBuffer is not defined"?** Either the headers aren't configured or the browser doesn't support cross-origin isolation. Look in the DevTools Network tab to confirm that the headers are sent, make sure they appear on ALL responses rather than only the HTML, and check whether a CDN or proxy adds conflicting headers.

**Is third-party content blocked?** The COEP value `require-corp` blocks resources that have no CORS headers. Switch it to `credentialless`, or mark external resources as follows:

```html
<img src="https://example.com/image.jpg" crossorigin="anonymous">
```

**Is the service worker failing?** The guide attributes this to a worker that is unregistered or not at the root. Keep `coi-serviceworker.js` in the root directory, inspect its registration under DevTools > Application > Service Workers, and try a hard refresh (Ctrl+Shift+R).

**Are the headers present while SharedArrayBuffer remains unavailable?** Here the guide is tentative: the cause is possibly a Chrome version below 92 or another browser limitation. Update the browser to its latest version, check incognito browsing (some extensions can interfere), and verify that COOP and COEP are both present.